**Q: Can my app show users a list of their earlier agent conversations? I'm on the Claude Agent SDK for TypeScript and don't want to dig through files myself.**

Yes. Version 0.2.53 of the Claude Agent SDK for TypeScript added `listSessions()`, which discovers past sessions and lists them with light metadata. Version 0.2.75 added an `offset` option to `listSessions` for pagination, so a long history can be shown a page at a time.

When you already know which session you want, a full listing is unnecessary. The same 0.2.75 release added `getSessionInfo(sessionId, opts?)`, which looks up the metadata of a single session by its ID. Both `offset` and `getSessionInfo()` need 0.2.75 or later, while plain listing works from 0.2.53.